Someone who reads only the first page of an earnings update report should find the rating stated clearly (for example RAISE TO BUY or MAINTAIN OUTPERFORM) and the updated price target in a prominent spot. Old and new estimates appear in a summary table, and 3-4 bullets, each a paragraph long and led by ■, carry the commentary. These are the Page 1 Requirements of the earnings-analysis skill in the earnings-reviewer plugin of anthropics/financial-services, whose agents draft analyst work product for review by a qualified professional.